**I'm on the free plan and can't find Cowork anywhere. Which plans and devices have it?**

Claude Cowork is only on paid plans: Pro, Max, Ultra, Team, and Enterprise. It runs on four surfaces, which are desktop, web, mobile, and the Claude in Chrome side panel.

The Claude Desktop app for macOS, Windows, and Linux (beta) offers Cowork on every paid plan, and you can download or update it at claude.com/download. Web and Claude Mobile have narrower rules. They support Pro, Max, Ultra, and Team plans, with Team access in beta. On an Enterprise plan, Cowork appears on web and mobile only when an owner enables it.